**Q: Which request field sets up fallback on the server, and what should I read before using it?**

The field is `fallbacks`. It drives server-side fallback on Claude Platform, one way of having another model take over a refused request.

Read the "Server-side fallback requests" reference page, which covers three areas. It gives the rules for the `fallbacks` field itself. It explains how each attempt's settings resolve, which is what you need in order to know the settings a given attempt ends up with. It also describes how server-side fallback works with other features, so consult that part if your request already uses other platform features. What comes back afterward is covered separately, under "Server-side fallback responses".